**Finding things inside a project**

*I want my agent to locate all the test files and then find every line that mentions a deprecated function. Someone said the only search tool in Claude Managed Agents is the web one. True?*

No, the built-in toolset `agent_toolset_20260401` has two more search tools. `glob` does fast file pattern matching with glob patterns, so it answers "which files match this pattern?" `grep` searches text with regex patterns, so it answers "where does this text appear?" For your task, `glob` covers locating the test files and `grep` covers finding the deprecated function's name.

`web_search` is a separate tool that searches the web for information. Both `glob` and `grep` are on by default when the toolset is included. Claude Managed Agents is in beta (header `managed-agents-2026-04-01`).